A board game publisher is about to open its production channel in Slack to a printing partner's workspace. The developer's setup script records which toolsets Claude has in each channel and treats that record as fixed once a channel is configured.

Opening the channel undoes that assumption. The toolsets are Bundles, named sets of access such as connectors, repositories and plugins, which the Claude Tag API attaches to Slack channels and workspaces. That API is in beta and available to Claude Enterprise organizations only. When a channel is shared with another workspace, the Bundles that apply in it change. The script's earlier record can't be relied on for the production channel after sharing, so the publisher should plan for the difference and review the [rules for attaching to a channel](https://claude.com/docs/claude-tag/admins/attach-to-scope#attach-to-a-channel) before inviting the printer's workspace.